**Our Agent Skills registry has purpose, owner and version. That's complete, right?**

Not quite; two fields are missing.

**Dependencies** lists what the Skill requires in order to run: MCP servers, packages or external services. **Evaluation status** records the date of the Skill's last evaluation and its results.

With those added, each entry has five fields: purpose, owner, version, dependencies and evaluation status. The extra two let an admin see which Skills rely on a given MCP server, or which ones have gone a long time without an evaluation. That second view is useful because evaluations of Agent Skills for Claude should be rerun periodically to detect drift or regressions as workflows and models evolve.